From 2-3 months to 30 minutes: that is the reduction in job title classification time that Anthropic reports for one customer using Claude in Amazon Bedrock. The 30-minute version is an automated process for categorizing titles. The customer in this case study is Aura Intelligence, a company that supplies workforce insights to management consulting firms, private equity firms and hedge funds.